The Zoom plugin's Meeting SDK camera control example drops its stored camera helper pointer in two situations. One is a deliberate release, where it calls `GiveUpControlRemoteCamera()` before assigning `nullptr`, as shown below. The other is a control request whose result is anything except `CameraControlRequestResult_Approve`; approval alone triggers camera movement. That check on the result happens inside the callback `onCameraControlRequestResult(userId, result)`.

```cpp
void ReleaseCameraControl() {
    if (m_currentCameraHelper) {
        m_currentCameraHelper->GiveUpControlRemoteCamera();
        m_currentCameraHelper = nullptr;
    }
}
```